**Claude waits even though the session began in auto mode**

A Claude Code session that originally started in auto or `bypassPermissions` mode can still end up with Claude waiting on its JavaScript in the experimental Code Mode feature, rather than running it in the background. Check which permission mode is active now. Returning to the original mode takes repeated presses of `Shift+Tab`. Should that change nothing, leave the session and, with Code Mode on, relaunch using `claude --continue --permission-mode auto`.